A typo in a tool description sent ten turns ago invites an in-place correction, and a definition that has since been superseded invites deletion. On the Claude API, either action is an edit to the history like any other, and edits are what the preserved thinking check looks for when thinking blocks are replayed. The typo is fixed by appending a corrected same-name definition, which replaces the tool from that message on. This applies to `role: "system"` messages carrying `tool_addition` definitions in the `inline-tools-2026-09-15` beta.